`error.details.error_code` is the place in the response body where the Claude API's Add RBAC Group Member endpoint reports the code of an endpoint-specific error, for example `rbac_group_grants_owner_access`. Besides these specific errors, the endpoint can return the general HTTP errors that any method can return. Add RBAC Group Member adds a User to an RBAC Group and is available to Claude Enterprise organizations only.